**Running a setup script for fresh sessions but not resumed ones**

Elias, a backend developer, has a slow preparation script that starts whenever a Claude Code session begins, including when he merely picks up yesterday's work. He wants it limited to new launches.

The script is a Claude Code hook on `SessionStart`, and adding a `matcher` (the filter on a hook event) narrows it:

```json
{
  "hooks": {
    "SessionStart": [
      {
        "matcher": "startup",
        "hooks": [
          { "type": "command", "command": "/path/to/prepare.sh" }
        ]
      }
    ]
  }
}
```

Each session-related event filters on its own set of values:

- `SessionStart`, how the session started: `startup`, `resume`, `clear`, `compact`, `fork`
- `SessionEnd`, why it ended: `clear`, `resume`, `logout`, `prompt_input_exit`, `other`
- `Setup`, which CLI flag triggered setup: `init`, `maintenance`
- `PreCompact` and `PostCompact`, what triggered compaction: `manual`, `auto`
- `Interrupt`, the interrupt source: `user`, `session`, `system`